Join, observe, transcribe, summarize, or act: these five verbs describe the jobs that a Zoom meeting bot might need to do. When Claude helps someone build such a bot with the partner-built Zoom plugin, its first instruction is to clarify which of them the bot needs. That instruction is step one of the `/build-zoom-bot` skill, found in Anthropic's `anthropics/knowledge-work-plugins` GitHub repository.